So that a business owner does not read precision that isn't there, a lead list sorted by fallback CRM fields carries no numbers: the score column is removed altogether, and the list is marked "ordered by CRM signal". This applies when HubSpot leads score almost identically and are ordered by a ladder of fields instead of the composite. Claude is told never to show that ladder order as a score, under the lead-triage skill of Anthropic's Small Business plugin.